An airline is reorganizing its AWS accounts, and the team behind a crew-manual Q&A tool asks what happens if the bucket that it connected to Claude gets replaced or retired next year. A sister team with its own Anthropic organization has also asked to share the bucket.

That bucket is customer-owned storage for Enterprise Frontier Safeguards (EFS), in beta on Claude Platform on AWS, and the choice is only partly reversible. Replacing it is possible, since the bucket can be changed. Retiring it altogether is possible too, but stopping its use takes the workspace off EFS. One effect may outlast the bucket: customer-owned storage can permanently turn on Access Transparency, the record of Anthropic personnel access to the data it covers.

The sister team should get its own bucket. Each one should be planned for use with one Anthropic organization only.